Datasets from four collaborating labs pass across the desk of Amara, a data steward at a research institute. She wants to know which shared storage service for research data Anthropic's Bio-Research plugin already connects to, and which others it mentions.

In this plugin from the `anthropics/knowledge-work-plugins` repository, the category is Data repository. Plugin files call it `~~data repository`, a placeholder for whatever tool the user connects in that category. The server included is Synapse; the plugin's README credits this category's server to Sage Bionetworks and describes it as collaborative research data management. Three services are listed in `CONNECTORS.md` as other options: Zenodo, Dryad and Figshare.

If a collaborating lab prefers one of those three, the plugin's design allows it, because any MCP server (an integration to a data source or tool) in the category works.